**Q: GitHub eats `claude-cli://` links, but our wiki lives there. Any way to still share one?**

Put the URL in a code block. Platforms such as GitHub strip link schemes other than `http` and `https`, so a Claude Code deep link written as a Markdown link loses its URL and keeps only its label. In a code block, the full URL stays visible:

```text
claude-cli://open?repo=acme/payments&q=review%20open%20PRs
```

Readers copy it and paste it into their browser's address bar. Claude Code then opens in a new terminal window with the prompt pre-filled, and nothing is sent until they press Enter. Each reader's machine needs the `claude-cli://` handler registered first, which happens when they send a prompt in an interactive `claude` session.